`telemetry_destination_id` is a field in the Claude API's response to a request that deletes a telemetry destination, an OTLP endpoint configured to receive OpenTelemetry spans. It appears when the request is sent without the header `anthropic-beta: telemetry-destinations-2026-08-11`. In the beta, the same response named the field `id`, and requests that still send the header keep that name.

```
With the beta header:     id
Without the beta header:  telemetry_destination_id
```